Rogo is an AI platform built specifically for finance. Anthropic's customer Q&A with the company, titled "How Rogo evaluates frontier models for institutional finance," lists its industry as software, its company size as startup, and its location as North America. The Anthropic product that Rogo uses, according to the same profile, is the Claude Platform.